A request to delete an organization and a deletion carried out by a bulk operation are distinct entries in the Claude Compliance API activity feed, returned by `GET /v1/compliance/activities`. The request is logged as `org_deletion_requested`, and the bulk deletion as `org_deleted_via_bulk`. At the other end of the lifecycle, organization creation that got blocked is logged as `org_creation_blocked`.